# Lab: two sandboxes, one without a pod

This lab saves `/workspace` files during a Kubernetes restore of self-hosted Claude Managed Agents. The environment's namespace is `cma`; use your own after `-n`.

Begin with a listing. The `anthropic.com/session-id` label fills the `SESSION` column. On Google Kubernetes Engine (GKE), replace `sandboxclaims` with `sandboxes`.

```bash
kubectl -n cma get sandboxclaims -o 'custom-columns=NAME:.metadata.name,SESSION:.metadata.labels.anthropic\.com/session-id,SANDBOX:.status.sandbox.name,CREATED:.metadata.creationTimestamp'
```

A restore endangers sessions created since the backup, so compare `CREATED` with the backup time. Suppose two rows are newer.

For the first, take the `SANDBOX` value (`NAME` on GKE) and run `tar` in the `worker` container:

```bash
SANDBOX=<sandbox-name>
kubectl -n cma exec "$SANDBOX" -c worker -- tar -C /workspace -cf - . > "$SANDBOX.tar"
```

For the second, `kubectl` finds no pod. Install `jq` and build a temporary pod from the sandbox's `.spec.podTemplate.spec`. It mounts the claim `workspace-$SANDBOX` read-only and is deleted at the end:

```bash
kubectl -n cma get sandbox "$SANDBOX" -o json | jq --arg volume "workspace-$SANDBOX" '{
  apiVersion: "v1", kind: "Pod", metadata: {name: ("copy-" + $volume)},
  spec: (.spec.podTemplate.spec | {
    runtimeClassName, nodeSelector, tolerations, imagePullSecrets, securityContext,
    automountServiceAccountToken: false, restartPolicy: "Never", terminationGracePeriodSeconds: 1,
    containers: [.containers[] | select(.name == "worker") | {
      name: "copy", image, resources, securityContext, command: ["sleep", "3600"],
      volumeMounts: [.volumeMounts[] | select(.mountPath == "/workspace") | .readOnly = true]}],
    volumes: [{name: "workspace", persistentVolumeClaim: {claimName: $volume, readOnly: true}}]})}' \
  | kubectl -n cma create -f - &&
  kubectl -n cma wait "pod/copy-workspace-$SANDBOX" --for=condition=Ready --timeout=5m &&
  kubectl -n cma exec "copy-workspace-$SANDBOX" -- tar -C /workspace -cf - . > "$SANDBOX.tar"
kubectl -n cma delete pod "copy-workspace-$SANDBOX"
```

Finish by running `tar -tf` on both archives to see whether the expected files are there. An agent produced these files, so handle them as untrusted: extract them in an empty directory, and keep `git` from running there, including through an editor or shell prompt.